An Azure customer who wants to pay for Claude through Azure billing and authenticate with OAuth does not have to give up Messages API features. Tool use, Agent Skills, the Files API, PDF support, extended thinking, and prompt caching (5-minute as well as 1-hour) are all part of the full Messages API access on offer. The product that provides this is Claude in Microsoft Foundry, which Anthropic released on November 18, 2025.